Application inference profiles on Amazon Bedrock work with the Claude Security GitHub Action when they are wired in at three points. Each profile's ARN goes in the IAM role's policy, and also in the line for its model (`default_sonnet_model` or `default_opus_model`). The action's `model` input is then set to the alias with `model: opus`. An ARN given in `model` alone is refused.